**Q: My Python Agent SDK code watches for `TaskOutput` calls to see what background jobs printed, and they've stopped showing up. Did something break?**

Nothing broke on your side. `TaskOutput` was a built-in tool that fetched output from a background task, whether that task was still running or already finished, and it also answered to the alias `BashOutput`. Claude Code v2.1.277 removed it. From that version on, Claude gets the same information by opening the background task's output file with the ordinary `Read` tool. If you're on v2.1.277 or later, expect `Read` calls against that output file in place of any `TaskOutput` or `BashOutput` call, and update code that looks for either old name.